**Q: I'm new to administering Claude Code. Can a user's plugin tamper with what our company plugins log, or feed them fake environment values?**

Not where the built-in sec-default mod is seated. Company plugins sit in the organization's `prepend` or `append` tiers, and a person's installed plugins sit in the user tier between them. sec-default sends four events from `prepend` and `append` plugins past the user tier: `ui.log` lines, `env.get` reads, `env.set` writes and `wasm.compile` compiles. No user hook can rewrite or drop what those plugins log or set, answer what they read, or read or replace the WebAssembly they run. The same events from other callers pass, except that `env.set` is guarded on pinned variables.